**Is there a Claude plugin that turns a video into a written transcript?**

Yes. Video to Text, a plugin listed in the Claude marketplace and made by Pagespool, does this job. It transcribes a video and returns a clean, readable transcript marked with times and speakers, so a reader can follow who spoke and at what point in the recording. The finished transcript can come back in two ways: directly in the chat, or as a file. Someone who wants a written record of a recorded panel discussion, for example, could read it in the conversation or take the file away to work with elsewhere.